# Four boundaries around a Message Batch

A Message Batch is a set of Messages requests submitted together to the Message Batches API for asynchronous processing. Several boundaries surround it, and each answers a different design question.

**The size boundary: how much fits?** A batch holds at most 100,000 requests or 256 MB, whichever comes first. If the total request size goes beyond 256 MB, the submission might be refused with a 413 `request_too_large` error. A very large dataset can be divided into multiple batches, which are also easier to manage.

**The Workspace boundary: who can reach it?** A batch and its results are isolated in the Workspace where the batch was created. API requests made in that same Workspace can access them, as can users who have permission to view Workspace batches in the Console. A request from a different Workspace cannot. Downloading results in the Console can be switched off for the whole organization or for individual workspaces.

**The request boundary: what do requests share?** Requests that travel in one batch are still processed independently, and no data leaks from one to another. Separation also has a time dimension: results remain available for only 29 days and follow Anthropic's data retention policy.

**The rate limit boundary: what does it compete with?** The Message Batches API limits HTTP requests, and it separately limits the number of requests in need of processing. Neither touches synchronous traffic, since batch usage does not affect the rate limits of the Messages API. A team that splits a dataset into many batches should still keep the two batch limits in view.